# Broadcast, Private Message and Threaded Reply Compared

Anthropic's knowledge-work-plugins repository includes a partner-built Zoom plugin, and its C++ chat example for the Windows Meeting SDK shows three ways to address a message. All three share one builder pattern.

## What they have in common

Each function first confirms that the `IMeetingChatController` exists, then calls `GetChatMessageBuilder()` on it to get an `IChatMsgInfoBuilder` and checks that pointer too. It sets the text with `SetContent`, the recipient with `SetReceiver` and the kind of message with `SetMessageType`. `Build()` turns those settings into an `IChatMsgInfo*`, which is passed to `SendChatMsgTo(msgInfo)` only if it is not null.

## Where they differ

| Function in the example | `SetReceiver` argument | `SetMessageType` argument | Extra call |
|---|---|---|---|
| `sendMessageToAll` | `0`, meaning everyone | `SDKChatMessageType_To_All` | none |
| `sendPrivateMessage` | the recipient's `unsigned int` user ID | `SDKChatMessageType_To_Individual` | none |
| `sendThreadedReply` | `0` | `SDKChatMessageType_To_All` | `SetThreadId(threadId)` |

Moving from a broadcast to a private message changes two lines, because the receiver and the message type both switch:

```cpp
builder->SetReceiver(userId);  // Specific user ID
builder->SetMessageType(SDKChatMessageType_To_Individual);
```

A threaded reply keeps the broadcast settings and adds one line that names the existing thread. That line comes before `Build()` and `SendChatMsgTo`:

```cpp
builder->SetContent(message);
builder->SetReceiver(0);
builder->SetMessageType(SDKChatMessageType_To_All);
builder->SetThreadId(threadId);  // Reply to existing thread
IChatMsgInfo* msgInfo = builder->Build();
```